**How Claude API limits are divided within an organization**

An organization on the Claude API doesn't have one single limit for all traffic. Model families have their own limits, and features such as `batch`, `files` and `web_search` have theirs, with values set at the organization level. In one Claude Cookbook example, `batch` showed limits on enqueued batch requests and requests per minute, while the group covering `claude-sonnet-5` showed input token, output token and request limits per minute. Each of these sets is a rate limit group, readable by organization admins through the Admin API.